Eighty-eight percent of executives planned to raise their AI investment in the year Anthropic wrote about retail AI adoption, according to a PwC report. Anthropic quoted the 88% figure but argued that "investment alone isn't the bottleneck" for retailers. The citation and the argument both appear in "How leading retailers are turning AI pilots into enterprise-wide transformation", the claude.com article announcing Anthropic's retail AI transformation guide.